# Read the stop reason first: steering workflow runs from an idle session

After a `user.interrupt`, the way to direct open workflow runs in Claude Managed Agents (beta) is a `user.message`. Workflow runs are background executions of programs that the agent wrote. You ask the agent either to continue them, which they might be waiting for, or to stop them, which ends each with `result` `{"type": "stopped"}`. Whether the message is accepted depends on why the session is `idle`.

**Idle with `requires_action`.** A thread is waiting on your client, and the message returns 400 until you answer. A session with async tools is the exception and can accept it. The interrupt might have left calls from run threads pending, and each needs a reply, even one you no longer want:

- Deny a call that asks for confirmation.
- For an allowed custom tool call, return a result with `is_error` set to `true` and text in `content` giving the reason. Java and PHP name the flag `isError`, and C# and Go name it `IsError`.

**Idle with `budget_reached`.** The message returns 400 until you raise or remove the budget. That change has a side effect to plan for, even if your aim is to stop the runs: it resumes those that the budget paused. Runs that the interrupt also paused don't resume from the budget change, so ask the agent to continue them if you want them back.

**Editing the agent isn't a way to steer.** The underlying agent accepts updates while runs are open, but the session keeps its own copy. Updating the session's own `agent` returns 400 until every run has its `workflow_run.status_ended`.